**`BaseTool`, struct tags, annotated classes, `betaTool()`, `BetaRunnableTool`: the two safe setups**

Ruby `BaseTool`, Go struct tags and Java annotated classes define Claude tools but let a missing required field pass. TypeScript `betaTool()` and PHP `BetaRunnableTool` give `run` the parsed value as is. This matters once `eager_input_streaming` is on, because the Claude API then stops validating that tool's input. Either of two setups is safe with these tool runner (beta) helpers: put schema validation inside `run`, or leave `eager_input_streaming` off for that particular tool so that the server's default buffering and validation apply.